A clinic student who needs a first version of an eviction answer, demand letter, protective order or asylum application can get a jurisdiction-aware draft, though never a finished document, from `/draft [doc]` in Claude for Law School Clinics. For case analysis, the same Anthropic plugin offers an IRAC scaffold that points out where research is still missing and leaves the analysis unwritten. That scaffold comes from the `/memo` command.